A bicycle-parts retailer runs a compatibility assistant on the Claude API, and every request opens with the same long catalog of frame and drivetrain specifications. The developer has an eval, a scored set of test questions, and wants to start logging cost per question today to find a cheaper setup.

One check has to come before that log: prompt-caching health, which is Step 0 of an eval-driven cost-reduction search. Prompt caching reuses a repeated prefix such as the catalog. It is configuration, not one of the levers being searched, but every later cost figure is accurate only if the cache is working.

The quick check confirms that cache breakpoints are set, that the cached prefix contains no dynamic content, and that `cache_read_input_tokens` is nonzero in responses. Once all three hold, the developer can start recording costs, repeating the check after every model or effort decision.